An administrator lists MCP servers for the whole organization, and nobody receives them in Claude Code. One common cause is where the list was saved. User settings, project settings, local settings, and the Windows HKCU registry, which is per user, all count as user-editable places, and Claude Code disregards an organization's provided servers there. The list has to sit in an admin source, for example a managed settings file or server-managed settings. The key in question is `managedMcpServers`, which clients earlier than v2.1.259 ignore wherever it is set.